**One markdown reply, several chat surfaces**

Formatted replies can be written once, in standard markdown, and still display correctly on different surfaces in the Chat SDK × Claude Managed Agents quickstart. In the browser, `react-markdown` inside `web/app.tsx` does the rendering, because the web path leaves the markdown as it is. For Slack or WhatsApp, conversion to the platform's markup is handled by Vercel's Chat SDK. The method that takes the markdown in every case is `thread.post()`.